**The lifecycle of plugin MCP servers in Claude Code**

A Claude Code plugin may bundle MCP servers, and Claude Code manages their connections automatically at several points in a session.

The first point is startup, when Claude Code connects the servers of every enabled plugin. Two cases differ. A remote plugin server, meaning one that uses HTTP or SSE, can appear in `/mcp` with the `cached` status if it has been used before. A stdio plugin server whose connection failed less than 15 minutes earlier is skipped.

The second point is a change to the plugin set. Enabling or disabling a plugin mid-session connects or disconnects its servers when the change applies. Sessions without an interactive terminal are an exception: `/reload-plugins` neither connects nor disconnects plugin MCP servers there, and the change waits for the next session.

A reload does not disturb everything. Plugin servers whose configuration has not changed keep their live connections. The same holds when the session's MCP server list is replaced from the Agent SDK without naming those servers.

Moving the session to another directory is a further point. On v2.1.246 or later, `/cd` makes Claude Code connect the servers of plugins that the new directory's settings enable and disconnect the servers of plugins that are no longer enabled. Plugins that still need an install are skipped.

Cloud sessions add one more behavior. When an MCP call targets a plugin server that has no connection yet, as can happen just after an idle session wakes, the call starts that server on demand and waits until it connects.